The opaque placeholder of a vault `environment_variable` credential in Claude Managed Agents stands in for a secret inside the agent's shell until the real value is substituted at egress. The approach doesn't fit in these situations:

- The client validates the key's format locally and rejects the placeholder.
- The secret must never leave your infrastructure.
- The call needs binaries that live on your host.

Self-hosted sandboxes also don't support the credential yet. Each of these cases calls for a host-side custom tool, which your orchestrator executes with its own credentials.